A private equity deal room full of documents is an example of the vast unstructured data that lean investment teams have to analyze, and for that work they need enterprise-grade tools that don't require technical expertise. The reason, as CTO Ed Chu put it in Anthropic's case study of BlueFlame AI, is that his company's clients often lack in-house development teams even though they are very sophisticated in finance and analytics.